A law student who brings up their own lease, a parking ticket or a friend's arrest during bar drilling may need a lawyer rather than a practice question. Anthropic's law-student plugin in the claude-for-legal repository tells Claude to stop in such cases and explain that neither it nor the student, who is not yet a lawyer, can give legal advice. The referrals it names are legal aid, the school's clinic, a lawyer referral service, or a private attorney if there is money. General concepts remain on offer as study. This is the real-matter check in `bar-prep-questions`.